The total a business owes across all vendors should be read from the accounts payable (A/P) line of the QuickBooks balance sheet, according to the QuickBooks report traps file in Anthropic's Small Business plugin. Narrower questions go to the aging detail call, `qbo_accounting_get_ap_aging_detail`, which skills are told to constrain. When the question concerns a window of dates, the constraint is `due_before`, and when it concerns a single vendor, it is `vendor_name`.